A data engineer's hourly job copies new cloud Cowork sessions into a warehouse, asking each time for sessions created since the last run. A spot check shows that a few never arrived.

The cause is late arrival. On the Compliance API's `GET /v1/compliance/apps/sessions/remote`, a remote session (a Cowork session in an Anthropic-managed cloud environment) can join the list some time after its `created_at`, behind sessions that were already returned. Back-to-back windows skip it.

When polling with `created_at.gte` or `created_at.gt`, the job should start each window well before the previous poll began, then deduplicate the repeats by `id`. If the last poll began at 14:00, for example:

```http
GET /v1/compliance/apps/sessions/remote?created_at.gte=2026-03-10T08:00:00Z
```

An overlap still does not cover every late session. To list those too, the job sends a request with the time filters omitted.